An e-learning company keeps its production quiz tutor in one Anthropic organization, and a developer has a personal account in another for experiments. She copies captured Claude Haiku 5.5 conversations to her laptop and plans to replay them with her personal key.

That run would tell her nothing about the tutor's code. She is measuring preserved thinking, where the Claude API checks whether a replayed `thinking` block still matches the conversation that produced it. A capture replayed with another organization's key is not diagnosed: detail such as the pattern and the changed path is given only for blocks that the calling organization created.

She needs an API key from the same organization that produced the capture. A dedicated key or workspace in that organization is ideal. With that key, `drop_block_probe.py` can replay the `captures/` directory and return results that describe the tutor's own history edits.